**RBAC Group member endpoints (Claude API)**

List RBAC Group Members, Add RBAC Group Member and Remove RBAC Group Member are three beta Organization endpoints of the Claude API. The first two share one path and differ by method: GET lists the members, POST adds a User. Removal uses DELETE with the User's ID appended. Membership of groups provisioned by an identity provider (source type `"scim"`) cannot be modified via the API.

```
GET    /v1/organizations/rbac_groups/{rbac_group_id}/members
POST   /v1/organizations/rbac_groups/{rbac_group_id}/members
DELETE /v1/organizations/rbac_groups/{rbac_group_id}/members/{user_id}
```